**Failed lookups and heavy polling as warning signs for MCP tasks**

A large number of failed task lookups, or status polling at an excessive rate, counts as a suspicious pattern on a Model Context Protocol implementation that runs tasks. Watching for patterns like these is something the task receiver (the side handling the task-augmented request) SHOULD do; the two cases are examples, not a complete list. The recommendation belongs to the security considerations of SEP-1686 (Tasks), a proposal from 2025-10-20 retained as a record of the experimental tasks design in MCP's `2025-11-25` specification.